After a week of planning calls, a technical program coordinator at a game studio has two piles to deal with. One is loose information about how the build process works, scattered and unsorted. The other is rough notes from the calls themselves. He uses Claude Code, the studio keeps its documents in Notion, and he wants to know which tool suits which pile.

The Notion plugin for Claude Code includes a skill for each, both drawn from the Notion Cookbook. Knowledge Capture is the skill for organizing information, which matches the scattered build-process material. Meeting Intelligence is the skill for processing meeting notes, which matches what he wrote down during the calls. They are two of the four specialized skills in the plugin; the other two are Research Documentation and Spec to Implementation.